**I've got a transcript and want Claude to come up with really good interview questions, the kind that get someone talking. How would you describe that job in a prompt?**

A useful model is the system prompt in the Claude Cookbook's Deepgram notebook (April 10, 2024), which is passed through the `system` parameter of the Anthropic Python SDK to `claude-opus-5-5`. It opens this way:

```text
Your task is to generate a series of thoughtful, open-ended questions for an interview based on the given context. The questions should be designed to elicit insightful and detailed responses from the interviewee, allowing them to showcase their knowledge, experience, and critical thinking skills.
```

The "given context" is the transcript, sent as the user message. Notice that the wording states both the output wanted and its purpose, which is drawing out detailed answers.